`MessageStream` and `AsyncMessageStream`, from `anthropic.lib.streaming`, are the classes to test for when code needs to recognise an object from the `client.messages.stream()` helper in the `anthropic` Python SDK 1.x. Testing such an object against `anthropic.Stream` or `AsyncStream` now gives `False`, as the compatibility shim and its `DeprecationWarning` were removed. `Stream` remains the right check only for a raw stream from `create(stream=True)`.

```python
from anthropic.lib.streaming import MessageStream

with client.messages.stream(...) as stream:
    isinstance(stream, MessageStream)
```